A platform administrator is about to let an AI agent act in her company's systems for dozens of teams. She wants to know which controls come with the platform and which she would have to build.

According to Anthropic's case study on Workato, enterprise governance is already built into Workato's platform for AI agents such as Claude. It lists three controls. Verified user access comes with role-based controls, so permissions follow a person's role. Rate limiting caps the pace of requests. Full recipe lifecycle management rounds out the set. The case study says these ensure Claude can operate safely at scale, and it gives Workato's goal as making AI agents powered by Claude a natural extension of how enterprises already orchestrate their operations.